**Decision guide: is a system connected? (prospect-intake skill, Claude for Financial Advisors)**

When an advisor asks the prospect-intake skill in Anthropic's Claude for Financial Advisors plugin to find a prospect's files, Claude has to work out which systems it can reach: the CRM (Redtail, Salesforce, Wealthbox), the firm's document store and email. The skill sets out how to decide.

1. **Are the system's tools in Claude's tool list?** If so, the system is connected and callable.
2. **Does the session offer `ToolSearch`?** Tools can be held back until `ToolSearch` loads them, so Claude is to search by the system's own name for anything not yet listed. Tools that come back mean the system is connected. Guessing at a tool-name prefix is ruled out, because real connector tool names carry opaque prefixes.
3. **Did `ListConnectors`, the connector registry, come back empty?** The status is unknown. According to the skill, this call can answer "No installed connectors found" while several connectors are live and working, and some clients render a user-facing card instead of returning data.
4. **Did `ListConnectors` return entries?** The field to read is `enabledInChat`.

| Entry | Meaning | Response |
|---|---|---|
| `connected: true`, `enabledInChat: false` | Authenticated but switched off for this chat | Tell the advisor they can enable it here |
| `connected` missing or `null` | Unknown | Do not report it as disconnected |

5. **Is anything connected?** Claude is to search the connected systems in parallel, so an empty result from one does not block the others. Two connected CRMs are the single exception and are not searched together. When no CRM, document store or email is connected, the skill has Claude state that plainly and fall back to upload.